The finance dashboard at a consulting group has a tile called "sessions where the owner forgot a cost code". It counts every Claude Enterprise cloud session whose labels come back empty, and some people on the reminder list say they did nothing wrong.

The tile misreads an empty value. On the Compliance API's remote session endpoints, under `/v1/compliance/apps/sessions/remote`, the `tags` object holds labels that users set, such as a cost code. A session with no tags has `{}`, but `{}` can also appear in cases such as these:

* The session is in a project.
* The session is stored under a customer-managed encryption key.
* The session's organization isn't eligible for tags.

An empty object therefore doesn't prove an omission, and users can tag only sessions they own outside a project. The developer can start by checking `claude_project_id` in the list response, then relabel the tile "no tags returned".